**Could someone show a complete curl for the Compliance API Activity Feed with two event types and a start date? I want uploads plus chat creations from April 1, 2026 onward.**

This request does it:

```bash
curl --fail-with-body -sS -G \
  "https://api.anthropic.com/v1/compliance/activities" \
  --data-urlencode "activity_types[]=claude_file_uploaded" \
  --data-urlencode "activity_types[]=claude_chat_created" \
  --data-urlencode "created_at.gte=2026-04-01T00:00:00Z" \
  -H "x-api-key: $ANTHROPIC_COMPLIANCE_ACCESS_KEY" \
  -H "anthropic-version: 2026-10-21"
```

Note that `activity_types[]` appears twice, once for `claude_file_uploaded` and once for `claude_chat_created`, because array-bracket parameters take one value each time. The `created_at.gte` sub-parameter sets the start of the time window. The key needs the `read:compliance_activities` scope. On Claude Models on Google Cloud (Anthropic managed) or Claude Platform on AWS, use the platform's base URL and credentials instead of a key.